A tunnel client's connections in a Claude Enterprise MCP tunnel close routinely, at any time of day, and any call in progress at that moment can fail. A failed call has to be sent again by the member or by Claude. The longer a call runs, the greater its risk, so build long-running tools on the MCP server to be safe when called more than once.